**The working folder for performance reviews in Claude Cowork**

A working folder is the single folder that Claude Cowork is pointed at for a task. For performance reviews, a manager drags the career framework, the review template, last cycle's reviews and the team roster into it, naming it something like `Reviews / 2026-Q1`. Cowork reads the framework from that folder and writes one draft per report back to it. Creating a Cowork project from the folder keeps the framework and the manager's writing voice attached.